**A reply on screen and zeros on the chart**

A florist's web developer sends a test request asking Claude for a greeting-card verse, and a cheerful couplet comes back. He switches tabs to see the request counted and finds nothing. Worried that the call went to some other account, he starts rereading his configuration.

Nothing need be wrong. With Claude Models on Google Cloud (Anthropic managed), usage data can take a few minutes to appear in the Claude Console, so the Usage page may show no data just after a first API call. The sensible step is to leave the configuration alone, wait several minutes and look at the Usage page again.

If he has closed the tab by then, he can return through the Claude page in the Google Cloud console: select the project, select **Anthropic managed**, and click **Open Claude Console**.